**Must the button say exactly "Sign in with Claude"?**

*I was told that's the only permitted label, but it reads oddly on our registration page.*

You have more room than that. The sign-in button for Claude Platform OAuth, which is in beta, can carry any of six phrases:

- Sign in with Claude
- Sign up with Claude
- Continue with Claude
- Log in with Claude
- Link your Claude account
- Link your Claude identity

"Sign up with Claude" would read naturally on a registration page, and "Continue with Claude" is another option. Take care with the two "Link" phrases: account and identity belong to the sign-in button, whereas "Link your Claude organization" is the phrase for the separate Linked billing button.